Twelve models are supported by client-side fallback, the beta middleware in the Claude SDKs that sends a refused request on to another model. The supported model IDs are `claude-fable-5-2`, `claude-mythos-5-2`, `claude-fable-5-1`, `claude-mythos-5-1`, `claude-fable-5`, `claude-mythos-5`, `claude-opus-5-6`, `claude-opus-5-5`, `claude-opus-5`, `claude-sonnet-5-6`, `claude-sonnet-5-5` and `claude-haiku-5-5`. That makes three Fable models, three Mythos models, three Opus models, two Sonnet models and one Haiku model.